# Quick reference card: `mcp_toolset`

**Product:** Claude Messages API, MCP connector (beta). The connector reaches remote Model Context Protocol (MCP) servers without a separate MCP client.

**Where settings go**

| Concern | Request location |
| --- | --- |
| URL, name and token of a server | An entry in `mcp_servers` |
| Which of that server's tools are on, and how they are configured | An MCPToolset object in `tools` |

**Required toolset fields**

* `type` is a string that must equal `mcp_toolset`.
* `mcp_server_name` is a string that matches the `name` of an entry in `mcp_servers`.

**Optional toolset fields**

| Field | Type | Use |
| --- | --- | --- |
| `default_config` | object | Settings shared by every tool in the set |
| `configs` | object | Overrides for single tools, with tool names as keys |
| `cache_control` | object | A prompt caching breakpoint for this toolset |
| `tools` | array | A pinned copy of the server's tool list |

Pinning with `tools` works only under the `mcp-client-2026-09-15` or `mcp-client-2026-11-21` beta header. The `mcp-client-2025-11-20` header does not support it.

**Tool options**

Both options are booleans, and both are accepted in `default_config` and in any `configs` entry.

* `enabled` turns a tool on or off. Its default is `true`.
* `defer_loading`, when `true`, keeps the tool's description from being sent to the model initially. Its default is `false`, and it is used with the tool search tool, which searches across large tool sets.

**Shape**

```json
{
  "type": "mcp_toolset",
  "mcp_server_name": "example-mcp",
  "default_config": {
    "enabled": true,
    "defer_loading": false
  },
  "configs": {
    "specific_tool_name": {
      "enabled": true,
      "defer_loading": true
    }
  }
}
```

In this object, only `specific_tool_name` is deferred, because its `configs` entry overrides the set-wide value.